**Q: First time on claude.ai/design. Where do I start if I want our company's look set up there?**

In standalone Claude Design, start with your organization:

1. In the lower left corner of the project picker, click the current organization name.
2. Select your organization, or create a new one.
3. Complete the onboarding flow you're redirected to.

Next come the assets that define your brand and product. You can upload them during onboarding, or afterward from your organization settings. Claude analyzes them and extracts a reusable design system, meaning your colors, typography, components, and layout patterns. Design systems are in beta on Pro, Max, Team, and Enterprise plans, and standalone Claude Design has its own separate setting.